A trainer preparing a session for junior on-call engineers wants an example of written instructions that teach an AI agent to produce an after-the-fact report on an outage. One such example is the `postmortem-report` skill in "Ship Your First Managed Agent", a workshop sample in Anthropic's anthropics/cwc-workshops GitHub repository. The skill is a `SKILL.md` file describing how the SRE (site reliability engineering) team of the workshop's fictional e-commerce stack writes a postmortem PDF. Its description line says when the skill applies:

```
name: postmortem-report
description: How the SRE team writes a postmortem PDF. Use this whenever asked for a postmortem, an incident report, a write-up to share, or a PDF of what happened.
```

The trainer can therefore show that any of those four requests is meant to bring the skill into use. The workshop is marked as not maintained and not accepting contributions.